# Lookup table: can this model ID use the MCP connector?

The MCP connector is the Messages API feature that connects Claude to remote Model Context Protocol (MCP) servers without a separate MCP client. Before adding `mcp_servers` to an existing request, find the request's model ID below. The table is arranged by model family.

| Family | 4-series IDs | 5-series IDs |
| --- | --- | --- |
| Opus | `claude-opus-4-8`, `claude-opus-4-7`, `claude-opus-4-6`, `claude-opus-4-5-20251101` | `claude-opus-5-6`, `claude-opus-5-5`, `claude-opus-5` |
| Sonnet | `claude-sonnet-4-6` | `claude-sonnet-5-6`, `claude-sonnet-5-5`, `claude-sonnet-5` |
| Haiku | `claude-haiku-4-5-20251001` | `claude-haiku-5-5` |
| Fable | None | `claude-fable-5-2`, `claude-fable-5-1`, `claude-fable-5` |
| Mythos | None | `claude-mythos-5-2`, `claude-mythos-5-1`, `claude-mythos-5` |

One more ID stands outside the numbered series: `claude-mythos-preview` is supported as well. That makes twenty models in total, six from the 4 series, thirteen from the 5 series and the preview model. Two IDs end in a date, `claude-opus-4-5-20251101` and `claude-haiku-4-5-20251001`, and they should be copied in full.

**Second lookup: the platform.** The feature is listed for these platforms, each with the same status:

* Microsoft Foundry: beta
* Claude Models on Google Cloud (Anthropic managed): beta
* Claude Platform on AWS: beta
* Claude API: beta

**Third lookup: data retention.** The MCP connector as a feature is not eligible for zero data retention (ZDR), and its data is retained under the standard policy.

For example, a service that calls `claude-sonnet-4-6` on the Claude API finds both its model and its platform listed, and it uses the connector as a beta feature.